A logistics company has a custom role in Claude for its warehouse planners, and the admin, Tomás, has been opening connectors one by one to decide how the planners sign in. He would rather settle it from the role.

Enterprise-managed auth, Claude's central connector authorization for Team and Enterprise plans, supports this. Tomás goes to Organization settings > Roles, opens the custom role, and selects its Connectors tab. The "How members connect" setting controls how that role's members authenticate:

- Individually: members sign in with their own accounts.
- Managed authorization: members connect through the identity source set for each connector, which is either IdP-managed (the company's identity provider) or Claude-issued (in beta).
- Set per connector: the admin chooses separately for each connector.

The first two options apply across every connector at once, and the third allows a mix.